# Briefing: The Personal Finance Beta Launch

**Announcement.** On November 5, 2026, Anthropic announced that Personal Finance in Claude, a feature for connecting bank and card accounts and asking Claude about one's money, was available in beta. The changelog entry lists the product as Claude and the account type as Individual.

**Timing.** According to the announcement, the rollout would start that same week. Anthropic described it as starting to roll out in beta, and it tied the first step for users to the moment the feature shows up for them.

**Eligibility.** Three plans were named: Pro, Max, and Ultra. The rollout was for the US. Anthropic's summary line put it this way: "Read-only, on Pro, Max, and Ultra in the US."

**First step for users.** The entry point is the Claude sidebar. Anthropic's instruction reads: "When you see Personal Finance in the sidebar, open it and connect one account."

**Example.** Consider a person in the US with an individual Max plan who read the announcement on November 5, 2026. That person met the stated plan and country conditions. The next thing to do was to watch for Personal Finance in the sidebar, open it when it appeared, and link a single bank or card account.